The effort level is what replaces `budget_tokens` once Messages API code moves from Claude Haiku 4.5 to Claude Haiku 5.5. It lives in `output_config` and governs the amount of thinking:

```json
"output_config": { "effort": "medium" }
```

Lowering the level makes Claude Haiku 5.5 think less, and on simpler requests the model can skip thinking completely. That makes a lower level the right pick for workloads that ran on Claude Haiku 4.5 with no thinking at all, or with a small budget meant to save tokens.